**Our GHES GitHub App for Claude Code is missing a permission. Do I have to delete it and reconnect?**

No, you can edit the existing app. If the GitHub App that connects Claude Code to your GitHub Enterprise Server (GHES) instance lacks any required permission or webhook event, open the app's settings on the GHES instance and add what's missing.

The change doesn't take effect immediately. GitHub asks an owner of each installation to approve the new permissions, and an installation keeps its old permissions until that approval happens. If the app is installed in several places, every installation needs its own approval, so let those owners know a request is coming. GHES support in Claude Code is available on Team and Enterprise plans.